Before a contract renewal, a procurement manager at a packaging plant needed a full picture of one supplier. The details were scattered across old email threads, chat messages, meeting discussions and shared documents, and he also wanted public information about the supplier's market.

Researcher, Microsoft's reasoning agent in Microsoft 365 Copilot, is built for this kind of complex, multistep research. It reasons over the web and trusted third-party data, and also over a user's own work content, including emails, chats, meetings and files. Because it draws on both outside and internal material, the manager could put his question to one agent instead of searching each place by hand. From September 24, 2025, Microsoft 365 Copilot licensed customers who opted in through Microsoft's Frontier Program could choose Claude Opus 4.1 to power Researcher.